**Doesn't the Claude Code diff mod have a file-write call among its file-system functions? I figured that's how it saves anything.**

It doesn't. The file-system calls that the `diff` mod makes on `$`, the engine object passed to its hooks, are `fs.list`, `fs.read` and `fs.stat`, and no write call is among them. Setting a value is covered by a different pair of calls: the mod uses `store.get` and `store.set`. It also calls `settings.read`. So for this mod, which provides the `/diff` pane of the session's uncommitted changes, the list is three `fs` calls, two `store` calls and one `settings` call.